**I keep hearing that Claude Code can now run a whole crowd of agents at once. What's actually going on there, and how many agents are we talking about?**

That feature is called dynamic workflows. Claude writes orchestration scripts on the fly, and those scripts run tens to hundreds of subagents in parallel within a single Claude Code session. Before any result comes back to you, Claude checks the work. Anthropic's claim about the payoff, made in its May 28, 2026 announcement, is that "Work you'd normally plan in quarters now finishes in days."